**Q: One of our engineers signs in to Claude Code all over the place. Does Claude for Government refuse the login once they have too many?**

The new sign-in goes through, and an existing one ends instead. When a user already has six active Claude Code sign-ins to Claude for Government, another sign-in by that same user ends whichever one is closest to expiring. The choice depends on expiry, which follows the organization's Session idle timeout or Maximum session length, with 30 days as the longest a sign-in can last.

Where the sign-in ended, Claude Code asks the user to sign in again, which they do with `/login` at the Claude Code prompt. Claude Code is currently in early access in Claude for Government.